**Q: I keep seeing Brex mentioned as a Claude customer. What does the company actually do, and how is it using Claude?**

Brex is a financial platform that combines global corporate cards, spend management, banking and travel. Anthropic's customer case study on the company lists it as a medium-sized financial services business located in North America, with AWS as its partner. According to that study, Brex is integrating AI capabilities directly into its core products using Claude in Amazon Bedrock, which means it runs Anthropic's Claude models through its Amazon Web Services environment. The focus of the work is expense management: how employees submit spending, how managers approve it and how finance teams audit it.